**I assumed that sending `match={"methods": ["POST"]}` in a Claude Tag domain update would append POST to what my allow entry already permits. Is that right?**

That assumption is wrong. When you update a Bundle's domain entry with the Claude Tag API (beta, Claude Enterprise organizations only), every list in the request overwrites the stored list. Nothing is merged. A default allow entry lets Claude make `GET`, `HEAD`, and `OPTIONS` requests on port 443, so sending only `["POST"]` would drop those three methods. To add `POST` and keep the rest, put all four in `match.methods`. With the Python SDK, the argument looks like this:

```python
match={"methods": ["GET", "HEAD", "OPTIONS", "POST"]}
```

Lists that you don't send, such as `hosts`, stay unchanged.